A newly created Claude Code agent proxy credential may be sent to hosts matching configured patterns such as "api.example.com" or "*.example.com", and the Compliance API feed (`GET /v1/compliance/activities`) shows those patterns in the creation event. The event lists no more than 100 of them. A credential configured with a larger set therefore appears with an incomplete list, and a boolean signals the gap. On the `ccr_agent_proxy_credential_created` activity, the patterns are in the optional `host_constraint` array and the signal is `host_constraint_truncated`.